Nadia manages IT for a consulting firm on a Claude Team plan. She keeps the firm's Claude add-ons in a Git repository and has drafted an email asking all eighty employees to paste its address into Cowork themselves.

The email isn't necessary. Selecting **Add marketplace** on Cowork's Plugins page is the route for a marketplace a person adds for themselves. To distribute plugins (packages that extend what Claude can do) to everyone in a Team or Enterprise organization, an Owner syncs the repository from organization settings instead. If Nadia holds the Owner role, she does the sync there herself. If she doesn't, she asks someone who is an Owner to do it. This organization-wide route applies to Team and Enterprise organizations.